**Q: My R script dies with `SSL connect error` when Claude Science tries to pull a file on our lab server. Is my R install broken?**

The cause may be the website itself. When R running for Claude Science (in beta) on your own compute, meaning a server, lab machine, or cluster you connected, fails with `SSL connect error`, the site may be using outdated encryption. Updating it is up to the site's admin.

There is a workaround until the admin does that. Ask Claude to download the file with R's `curl` package and to set both `ssl_cipher_list` and `ssl_ec_curves` to `"DEFAULT"`. For example:

```
Download the file with R's curl package, with ssl_cipher_list and ssl_ec_curves set to "DEFAULT".
```